At a pet boarding kennel, an agent arranges feeding schedules. The developer receives a notification when it pauses, copies the notification's name into an event filter, and cannot find the event that explains the pause.

Claude Managed Agents (beta) has two names here that differ by one letter. `session.status_idled`, with the final "d", is the webhook, the notification delivered to your endpoint. `session.status_idle`, without it, is the event type to filter on when you list a session's events.

The webhook fires each time a session goes idle, for any reason, so receiving it does not prove that the kennel's agent needs approval. Treat it as a cue to look: list the session's events filtered to `session.status_idle`, take the latest one, and read its `stop_reason.type` to learn why the session went idle.